An agency with many clients, or a business with several brands, sites, locations or markets, may want one identical review applied to all of its accounts together. In Claude, the Windsor.ai for Paid Media plugin can run that Windsor.ai review across them at once, returning a row for each client or brand along with flags. The component that does this is called `portfolio-analyst`.